**Isn't an idle timeout enough for streaming calls in an eval?**

*Our eval runner streams Claude API responses and kills any stream that goes quiet for a while. I figured that covers hangs, yet one case held its slot seemingly forever. Why?*

An inactivity timer can be defeated. A hung streaming connection may go on emitting keepalives indefinitely, so the stream never looks idle and your timer never fires. You need a hard wall-clock ceiling per case: a limit on total case time that ignores whether the stream seems alive. Only that reliably reclaims the slot.

When the ceiling fires, fail the case and record it as a timeout. Don't log it as a score of zero, which would hide the cause.